**I passed `claude-opus-5-6` to Microsoft Foundry and got `Deployment not found`. Isn't the model ID all I need?**

Not always, because Claude in Microsoft Foundry expects a deployment name. For either `Deployment not found` or `Model not found`, run through three checks:

1. Confirm that you have actually deployed the model.
2. Make sure `model` (`Model` in the C# and Go SDKs) holds your deployment name. The default name equals the model ID, such as `claude-opus-5-6` for Claude Opus 5.6, but if you chose a custom name in the Foundry portal, send that name.
3. Check that the model or deployment is available in your Azure region.